Rohan oversees operations for several salon branches. On a Monday he wants to see how each branch is doing, which card machines are registered, and whether last week's complaint to the payment provider has moved forward.

Each of these has a listed tool in the Pine Labs One connector for Claude, which works with a merchant's authenticated Pine Labs account. For the business as a whole there is `getMerchantOverview`. Stores are covered by `getStoreList`, `getStoreDetails` and `getStorePerformance`, and the POS (point-of-sale) terminals by `getPosTerminals`. On the support side, the connector lists `getIssueCategories` and `getTicketStatus`, the second matching Rohan's question about his open complaint. Everything these Pine Labs One tools return is scoped to the merchant account Rohan is signed in to.